With the demo running in one window and her editor in another, a bootcamp student named Sofia changes a setting in `config.py`, saves, and sends another message. The agent behaves exactly as before. She saves again, then wonders whether she edited the wrong file.

Anthropic's Agent SDK workshop (anthropics/agent-sdk-workshop) loads `config.py` once, at startup. The file is not hot-reloaded, meaning that a running agent doesn't pick up edits, so the session she is talking to still holds the old values.

The agent has to be restarted between config changes. Sofia presses Ctrl-C to exit and then starts the demo again:

```bash
./workshop demo
```

Each later edit to `config.py` needs the same stop and re-run before it takes effect.